`/anthropic/v1/memory_stores/{memory_store_id}/memories/{memory_id}` addresses a single memory in the beta Memory Stores API of Claude Managed Agents for Amazon Bedrock. The path holds two IDs, one for the store and one for the memory. GET retrieves that memory, POST updates it, and DELETE deletes it.

```
GET    /anthropic/v1/memory_stores/{memory_store_id}/memories/{memory_id}
POST   /anthropic/v1/memory_stores/{memory_store_id}/memories/{memory_id}
DELETE /anthropic/v1/memory_stores/{memory_store_id}/memories/{memory_id}
```